A merged pull request (PR) is the end point of the standard that customers apply to one autonomous coding agent. The sequence begins when a well-scoped ticket arrives, continues with the agent shipping the work, and finishes when the PR is merged. Scott Wu, CEO of Cognition, gave Anthropic this definition of real-world success for Devin, his company's AI software engineer, and said, "That's the bar our customers hold us to."